# mcpdod.lock

`mcpdod.lock` is the single-instance lock for `mcpdod`, the background daemon of the MCP Inspector's mcpdo tool (v2). It is an `O_EXCL` (exclusive-create) lock file in the daemon directory. If two daemons start at once, the lock lets exactly one of them win. A lock that a dead daemon left behind is reclaimed, whereas a live daemon is never taken over.